Thinking blocks that hold thinking titles behave like any other `thinking` block in the Claude Messages API. Titles are beta status lines that take the summary's place in the block when `thinking.display` is `"titles"`. When an application returns such a block to the API, it should send the block unchanged. The usual rules for sending thinking blocks back apply as they stand.